The team behind a tutoring app routes requests among several Claude models. Before building a handoff for answers that get declined partway, the team needs to know which models qualify and what switches the behavior on.

Refusal handling with Resumable Messages, in which a second model may take over a turn that the first model refused, is in beta. Requests carry the beta header `resumption-2026-10-08`. The supported models are:

- claude-fable-5-2, claude-fable-5-1, claude-fable-5
- claude-mythos-5-2, claude-mythos-5-1, claude-mythos-5
- claude-opus-5-6, claude-opus-5-5, claude-opus-5, claude-opus-4-8
- claude-sonnet-5-6, claude-sonnet-5-5, claude-sonnet-5
- claude-haiku-5-5

The team can compare its routing table with this list. A route on claude-sonnet-5-5 or claude-haiku-5-5 is covered, and so is one still on claude-opus-4-8. The model picked for the retry must also be one that a fallback credit retry allows.